A QA engineer running the tests of anthropic-sdk-python for the first time sees something listening on port 4010 of her laptop and wonders where it came from and whether she can avoid it.

The test script started it. In this repository, `./scripts/test` runs the test suite, and it starts a Steady mock server, a stand-in for the API, on port 4010 unless the environment variable `TEST_API_BASE_URL` is set.

```sh
./scripts/test
```

With the variable unset, this one command gives her both the mock server and the test run. If she sets `TEST_API_BASE_URL` before running it, the script runs the suite without starting the Steady server.